All winter, a ski resort's chatbot checked lift status before every reply without trouble. In spring the developer moved it from Claude Fable 5 to Claude Fable 5.1, touched nothing else, and every request came back as a 400. The request still held this line:

```json
"tool_choice": {"type": "tool", "name": "get_lift_status"}
```

That setting is forced tool use: it obliges Claude to call the named tool. Support for it on the Claude API is decided model by model, so a newer version in the same family can drop it. Claude Fable 5 and Claude Opus 5 accept `tool_choice` types `any` and `tool`, while Claude Fable 5.1 and Claude Opus 5.5 reject both. A move from Claude Opus 5 to Claude Opus 5.5 would break identically.

The repair is `{"type": "auto"}`, a prompt instruction to use `get_lift_status`, and a check that retries if the call is missing.